Connector governance is the part of Claude Enterprise that controls connectors, the links that give Claude context from tools such as Gmail, Google Drive, and Slack. Admins approve which connectors are available org-wide, and they set per-tool permissions. Anthropic also states that connectors respect the permissions users already have in the underlying systems.